**Questions and answers: how far Claude Code's disable variables reach**

*I set `CLAUDE_CODE_DISABLE_BACKGROUND_TASKS=1`. Why does something still run in the background?*
MCP tasks and the Monitor tool are outside its reach, and background sessions need `CLAUDE_CODE_DISABLE_AGENT_VIEW=1` as well. What it does remove is `run_in_background` on the Bash, PowerShell, and subagent tools, the Ctrl+B shortcut, background runs of forked skills, and the automatic backgrounding of subagents, long MCP tool calls, and timed-out shell commands.

*Bundled skills are off, so why can I type `/init`?*
Under `CLAUDE_CODE_DISABLE_BUNDLED_SKILLS=1`, built-in commands remain typable and are only hidden from the model. `/doctor` also remains typable; `DISABLE_DOCTOR_COMMAND` is the variable that hides it.

*My `@` mentions still expand into file content after I disabled attachments. What went wrong?*
Check where the variable lives, because project and local settings ignore `CLAUDE_CODE_DISABLE_ATTACHMENTS`. Once a value of `1` takes effect, attachment processing is off and `@` mentions are sent as plain text.

*Auto memory is active although my settings say `autoMemoryEnabled: false`. Why?*
Look for `CLAUDE_CODE_DISABLE_AUTO_MEMORY=0`, which forces auto memory on over that setting. Changing the value to `1` disables it, and Claude then creates and loads no auto memory files.

*Can a settings file restore the Artifact tool?*
Not once `CLAUDE_CODE_DISABLE_ARTIFACT` is `1`. The tool, which publishes session output as a private claude.ai web page, stays off. To disable it through settings instead, use `enableArtifact` set to `false`, or the deprecated `disableArtifact` key.